URL mode elicitation, as designed in Model Context Protocol (MCP) proposal SEP-1036 (created 2025-07-22), asks little of the MCP client. In this mode a server wants the user to open a URL for a sensitive, out-of-band interaction. The client's bearer token remains unchanged, and its only responsibility is to provide the user with context about the elicitation URL. SEP-1036 is Final and describes the design as accepted, so client authors should check the current MCP specification and its changelog for authoritative requirements.